# Troubleshooting: my new tool isn't available in an agent-sdk-workshop breakout

**Situation.** You added a `@tool` function to `tool_library.py`, the shared library of Anthropic's agent-sdk-workshop, and your breakout doesn't have it. Work through these checks, which apply to the Python Agent SDK code in that repository.

**Is the category listed for this breakout?** A breakout selects tool categories through `TOOL_CATEGORIES` in its own `config.py`. The category that holds your tool has to appear there:

```python
TOOL_CATEGORIES = ["knowledge", "notifications"]
```

**Did you run the breakout again?** The tool goes live on a re-run after the edit.

**Were both registration edits made?** For a tool added to an existing category, the function belongs in the `tools` list of that category's `create_sdk_mcp_server()` call. Its full name also belongs in the category's name list in `TOOL_CATALOG`, the dict at the bottom of the library. For `send_slack_message` in the `knowledge` category, the server line reads:

```python
tools=[search_knowledge_base, read_document, send_slack_message],
```

The matching catalog string is `"mcp__knowledge__send_slack_message"`.

**Is the full name spelled by the convention?** The pattern is `mcp__<category>__<tool_name>`. The separators are double underscores, and `<category>` is the key used in `TOOL_CATALOG`. A tool moved from the `"knowledge"` key to the `"notifications"` key needs its name changed to `mcp__notifications__send_slack_message`.

**Does the function have the required signature?** It must use `async def` and take exactly one `dict` argument, which is how the SDK hands over tool inputs:

```python
async def send_slack_message(args: dict) -> dict:
```